**Why is my browser looking for a file at all?**

*`ant beta:sessions connect --web` is supposed to show a Claude Managed Agents session, yet my browser says "File not found".*

The latest `ant` version opens the viewer through a file in the system's temporary directory, which redirects to the viewer's URL. A browser without access to that directory shows "File not found" or `ERR_FILE_NOT_FOUND`. The one-time URL survives that failure. On the machine running the CLI, try these in order:

1. Paste the printed URL into a browser's address bar within 2 minutes of printing. With no browser there, go to step 3.
2. If that fails or time ran out, press Ctrl+C, rerun with `--no-browser`, and paste the new URL.
3. Failing that, press Ctrl+C, rerun without `--web`, and use the terminal view.